Having an Owner turn a feature on is one of two prerequisites for extending Anthropic's Business Associate Agreement (BAA) to certain Claude Code features. The other is applying the unified HIPAA configuration; the earlier configuration for Claude Code (local mode) and Cowork (local mode) is not the one named for this coverage. The features subject to both prerequisites are Claude Code cloud sessions and Remote Control.